**Who tests Claude Desktop on 3P after provisioning, and what they look for**

Earlier conversations appearing in the list, a conversation that starts, and a task that starts are the three signs of a working swap. The tester is a non-administrator with previous use of Claude Desktop, and that person signs in to Windows, because the app reaches users only at their next sign-in. A missing sign is reported by the administrator to their Anthropic representative. This test closes the provisioning of the Claude Desktop on third-party (3P) offline package on Windows.